**Legacy models are usually the bargain option, aren't they? I picked Claude Opus 5 to keep costs down.**

That assumption fails here. At base price per million input / output tokens, the legacy Claude Opus 5 costs $5 / $25, and three of the four models in the current lineup undercut it:

- Claude Opus 5.6: $4 / $20
- Claude Sonnet 5.6: $2 / $10
- Claude Haiku 5.5: from $0.10 / $0.50

Only Claude Fable 5.2, at $8 / $40, is more expensive. Staying within the Opus family, a move from Claude Opus 5 to Claude Opus 5.6 saves $1 per million input tokens and $5 per million output tokens at base rates.